**Switching Node versions fails in WSL, where I installed Claude Code through npm**

*I run nvm on Windows and also inside WSL, where I installed Claude Code with `npm install -g`. Changing Node versions in WSL acts broken. Why?*

WSL imports the Windows PATH by default, so with nvm (the Node version manager) on both sides, the Windows nvm takes priority and version switching may break. Most often, though, nvm simply isn't loaded in your WSL shell. Load it for the current session:

```bash
source ~/.nvm/nvm.sh
```

To make that permanent, add the loader to `~/.bashrc` or `~/.zshrc`:

```bash
export NVM_DIR="$HOME/.nvm"
[ -s "$NVM_DIR/nvm.sh" ] && \. "$NVM_DIR/nvm.sh"
[ -s "$NVM_DIR/bash_completion" ] && \. "$NVM_DIR/bash_completion"
```

Native-installer setups of Claude Code don't need any of this.